Anthropic.Bedrock is the Bedrock provider of the Anthropic C# SDK. It is one of seven packages in the anthropics/anthropic-sdk-csharp workspace and is distinct from the core package, Anthropic. It is also a different package from Anthropic.Aws, which is the AWS provider. Release notes and version history for Anthropic.Bedrock appear in the changelog that this package maintains for itself.